Developers who want Claude to help plan, build or debug a Zoom Virtual Agent integration can turn to a reference that explains how such an integration is layered and what order its steps follow. The document is called "Architecture and Lifecycle" and belongs to the virtual-agent skill. That skill ships in the Zoom plugin, a partner-built Claude plugin for Zoom integrations, found in the anthropics/knowledge-work-plugins repository on GitHub.